**Q: I'm new to this topic. How does Notion sum up what it wants to become now that AI agents are part of the product?**

Notion Product Manager Eric Liu gave a one-sentence version in Anthropic's customer story about the company: "We want to be the place where people and agents meet to do work." The statement is an ambition voiced by Liu while describing Notion's future direction. It responds to a problem the story identifies, which is that most agent interactions involve one person and one agent on a single machine, with no visibility into the output and no approval workflows. Notion is building agent orchestration with Claude Managed Agents so that teams can delegate work to Claude directly from their task boards.